Writing tests for a public library's catalog kiosk, a Go developer wants one case for every way the conversation with Claude can finish without an error. He has hand-written the loop that runs Claude's shelf lookups and needs the full list of exits.

A manual tool loop in the Claude Go SDK has two normal endings. The common one is a stop reason that is neither `anthropic.StopReasonPauseTurn` nor `anthropic.StopReasonToolUse`. The rare one is a `tool_use` stop whose response holds no tool call. With nothing to run, the results slice stays empty, and the loop breaks so that no empty user message goes out:

```go
if resp.StopReason != anthropic.StopReasonToolUse {
    break
}
// ... run tool calls, filling toolResults ...
if len(toolResults) == 0 {
    break
}
```

Paused responses are handled above these lines with `continue`, so they never reach either exit.